**Q: Which option do I set in code to make Claude Agent SDK sub-agents run concurrently?**

Parallelism here is prompt-driven, not code-driven. In the Agent SDK (Python), the main agent, or orchestrator, spawns sub-agents by calling the `Task` tool. When the model emits multiple `Task` calls in a single turn, the SDK runs them in parallel. To get that, your system prompt needs to tell the orchestrator to do it. Anthropic's Agent SDK workshop suggests this wording:

```
When researching multiple topics, spawn a separate researcher for each in the same turn — don't wait for one to finish before starting the next.
```